An implied share price of $45.00 results when a hypothetical company with $500M of next-twelve-months EBITDA is valued at 11.0x EV/EBITDA: enterprise value (EV) comes to $5,500M, removing $1,000M of net debt leaves $4,500M of equity value, and 100M shares divide that into the per-share figure. The general rule is metric times selected multiple, less net debt, divided by shares outstanding. This calculation is the step of applying multiples to the target company in trading comps, as shown in the `valuation-methodologies.md` file of Anthropic's initiating-coverage skill in the anthropics/financial-services repository.